**Bug write-up: a script that read 404 as "organization deleted"**

*Symptom.* A nightly script called the Claude Compliance API's effective organization settings endpoint, `GET /v1/compliance/organizations/{org_uuid}/settings`, and marked an organization as removed whenever it received 404 Not Found. On its first run it marked all of them.

*Faulty assumption.* The script treated 404 as evidence about existence. This endpoint gives one indistinguishable 404 to an unknown organization, to an ID that is not a valid UUID, to an organization outside the parent's tree, and to a parent organization lacking access to the endpoint. Existence cannot be inferred from it.

*Diagnosis.* The IDs were valid UUIDs of linked organizations, and other Compliance API calls worked with the same key. That left access as the explanation: the settings endpoint is enabled for each parent organization separately from the rest of the Compliance API. When every request returns 404, the step to take is to contact your Anthropic representative.

*Causes ruled out.* A scope problem would have appeared as 403 Forbidden, the response to a key missing `read:compliance_org_data`. The same 403 goes to a key that carries only `read:compliance_org_settings`, the scope this endpoint required before June 30, 2026. That scope is retired and cannot be selected or granted at key creation; a new Compliance Access Key with `read:compliance_org_data` is the remedy.

*Changes made.*
- A 404 is now logged as "settings unavailable, cause undetermined".
- A run in which all targets return 404 raises a single alert about endpoint access.
- The target list contains linked organizations only, because the parent organization is not a valid target.